The maintainer of a small open-source library is writing a Claude plugin and wants it linked to GitHub, where the project is hosted, but he does not know where the connection is declared. The `code-quality` template shows how. It is the standard example in the create-cowork-plugin skill, part of the cowork-plugin-management plugin in Anthropic's knowledge-work-plugins repository, and it handles external service integration through MCP, configured in a file named `.mcp.json` at the plugin root.

```json
{
  "mcpServers": {
    "github": {
      "type": "http",
      "url": "https://api.githubcopilot.com/mcp/"
    }
  }
}
```

The file holds one `mcpServers` object. Inside it, the `github` entry sets `"type"` to `"http"` and `"url"` to `"https://api.githubcopilot.com/mcp/"`. To follow the template, the maintainer places `.mcp.json` beside `README.md` and the `skills/` folder, not inside `.claude-plugin/`, which in the template holds only `plugin.json`.